To reach a lead from a conversation, a Supersei user can have Claude send a WhatsApp message or email, answer in the shared inbox, or call from the user's CRM number and then log how the call went. Meetings can be booked or moved the same way, and reports, forecasts and the user's own daily numbers can be read. The Claude marketplace connector offering these abilities is Supersei CRM.